**Can an MCP server tell my client that something changed, or do I have to keep asking?**

It can tell you. The Model Context Protocol (MCP) supports real-time notifications, which let a server inform its clients about changes without being polled for them. A change to the server's tool list is one example. The result is a client that stays synchronized with the server and responsive to changes.

Two conditions apply. In protocol version 2026-07-28, change notifications are opt-in, so your client has to ask for them with a `subscriptions/listen` request. Delivery is also best effort only, with no guarantee that each notification is sent or received. Notifications therefore do not fully replace polling, and your client should still poll to keep its results fresh.